The `/claude-api` command takes a plain-language instruction, and two such instructions serve a Claude Fable 5.2 migration. This one has Claude report what would break and leave the code untouched:

```text
/claude-api list what breaks moving to claude-fable-5-2. Don’t edit code.
```

This one has Claude migrate an existing project to the new model:

```text
/claude-api migrate this project to claude-fable-5-2
```